**I'm new to Apple's Foundation Models framework. Can Claude hand me back an actual Swift struct, so I don't have to pick values out of a string?**

Yes. With the Claude for Foundation Models Swift package (beta), mark your type `@Generable` and pass it through the `generating:` argument. Fields can carry `@Guide(description:)` to describe what they hold. The value comes back through Claude's structured outputs feature, typed as your struct:

```swift
@Generable
struct Trip {
  @Guide(description: "Destination city") var destination: String
  @Guide(description: "Length in days") var days: Int
}

let response = try await session.respond(to: "Plan a trip to Tokyo.", generating: Trip.self)
print(response.content.destination)
```

`response.content` is a `Trip`, so you read its fields directly. The model must support structured output, as all compiled-in model constants do.